A food truck locator built in Ruby has a debug page where the developer wants to see everything Claude said during a request, from the first tool call to the closing answer, without handling messages one at a time as they arrive.

The Ruby SDK's beta tool runner, which executes tools and loops until Claude stops requesting them, provides `run_until_finished`. Its return value is the whole set of messages. That differs from Python's `until_done()` and PHP's `runUntilDone()`, which give back only the final message, so Ruby code must treat the result as a collection. The tools are `Anthropic::BaseTool` subclasses defined earlier:

```ruby
client = Anthropic::Client.new
runner = client.beta.messages.tool_runner(
  model: Anthropic::Model::CLAUDE_OPUS_5_6,
  max_tokens: 1024,
  tools: [GetWeather.new, CalculateSum.new],
  messages: [
    {role: "user", content: "Weather in Austin, TX? And what's 8 + 14?"}
  ]
)

all_messages = runner.run_until_finished
all_messages.each { |msg| puts msg.content }
```